**Test setup and activate: one check, two entry points**

**Test setup** and the External Storage activate request both have Anthropic check an Amazon S3 bucket before a workspace uses it for customer-owned storage under Enterprise Frontier Safeguards (EFS, in beta). **Test setup** is a button in the Claude Console's **Connect storage** dialog. Activate is the Admin API equivalent, where an External Storage is Anthropic's record of your bucket. Either way, Anthropic examines the bucket, the bucket's key, and the roles for Sealed Safety Data, which is the data that EFS keeps in your bucket.